An application that wants to slow its `speed: "fast"` requests before the Claude API rejects them can watch usage in the response headers named `anthropic-fast-*`. A person who wants the limits themselves can open `platform.claude.com/spending/rate-limits`, the Rate limits page in the Claude Console. If traffic still goes over, the response is a 429 error carrying a `retry-after` header. All of this concerns fast mode rate limits, which the API keeps separate from standard rate limits.